**Q: How long after enabling 30-day retention on a Claude Console Workspace does it kick in? And does it reach back to last week's requests?**

It normally applies to new requests right away, though in rare cases it can take up to an hour. If a call to a Covered Model such as Claude Fable 5.1 still returns the data retention error just after you accept the terms, that delay may be the reason.

It doesn't reach back. The change isn't retroactive and covers only requests sent after retention is turned on, so last week's requests fall outside it. This per-Workspace setting is available to Claude API organizations that use zero data retention.